# Questions and answers: protein work in Claude Science

**Which plugin set has the protein tools?**
Claude Science, a set of plugins in Claude, is split in two. The plugin named **Claude Science** is in **Claude Science: Research and analysis**. Every other plugin, including all the protein ones, is in **Claude Science: Life sciences**.

**Where are UniProt and InterPro?**
Both are in Gene and protein lookup, along with Human Protein Atlas, Antibody Registry, QuickGO, Ontology Lookup Service, MyGene.info, Europe PMC, Ensembl, Ensembl BioMart, and Alliance of Genome Resources. For papers, Biomedical literature covers bioRxiv and PubMed.

**Is AlphaFold DB the same as running AlphaFold2?**
No. AlphaFold DB is one of three resources in the Protein structure plugin, with RCSB PDB and EMDB. AlphaFold2 is a model that Claude can run when you connect your own compute with an NVIDIA GPU. Boltz-2, DiffDock-L, ESM-2, Borzoi, scGPT, and other models run that way too.

**What if I have no NVIDIA GPU to connect?**
Claude can also run AlphaFold2, Boltz-2, DiffDock-L, ESM-2, Borzoi, and scGPT through a cloud GPU service's connector. A connector lets Claude use an outside service, and here the service bills you for the use.

**Which plugin designs sequences?**
Protein design does sequence design with LigandMPNN, ProteinMPNN, and SolubleMPNN.

**Where do I look up compounds?**
Small molecules covers PubChem, ChEMBL, ChEBI, BindingDB, ZINC22, and Rhea.